**`default_inference_geo` and unpinned agents**

`default_inference_geo` is the workspace setting that decides where model requests are served for a Claude Managed Agents agent that has no `inference_geo` pin of its own. The value is resolved for each request at serving time. As a result, changing the default later affects more than new sessions: sessions that are already running pick up the change as well.